A warehouse inventory bot with stock-lookup tools once lost a manager's entire afternoon of context. Its code overwrote the stored conversation whenever the API paused to condense it, and that time the summary was missing.

Threshold compaction (Messages API beta, header `compact-2026-01-12`) with `"pause_after_compaction": True` can return a `compaction` block whose `content` is `None` in Python. This can happen when the summary is blocked, and occasionally when the request includes `tools`. The history should be replaced only when a summary was generated; otherwise the request continues with the full history. In this Python SDK code, `preserved_messages` holds the recent turns being kept:

```python
if compaction_block is not None and compaction_block.content is not None:
    new_history = [
        {"role": "assistant", "content": [compaction_block]}
    ] + preserved_messages
    messages.clear()
    messages.extend(new_history)

if compaction_block is not None:
    response = client.beta.messages.create(
        betas=["compact-2026-01-12"],
        model="claude-opus-5-6",
        max_tokens=16000,
        messages=messages,
        context_management={"edits": [{"type": "compact_20260112"}]},
    )
```